**Everyone says `anthropic` 1.x for Python is a tiny upgrade. So anything that ran on 0.x still exists, yes?**

Not quite. The upgrade is small, but version 1.x of the `anthropic` Python SDK removed long-deprecated API surface that 0.x still shipped. Code that relies on those old pieces has to be edited.

One example is the Text Completions API, which is gone in 1.x. You can spot its use by searching your code for `completions.create`, `HUMAN_PROMPT`, `AI_PROMPT` and `max_tokens_to_sample`. The `LegacyAPIResponse` class was removed too, so look for imports and annotations that name it.

The methods that remain were not restructured, and once 1.x is installed, `pyright` or `mypy` will flag nearly all of the required edits.